After reading that a company's own service can now refuse uploads to Claude, the operations manager of a hotel group wonders whether this has already started for his staff. Nobody on his team has changed any settings, and he is unsure whether his kind of account is even eligible.

The capability is file checks for Inference hooks, which lets an organization's endpoint, its own deciding service, allow or deny files uploaded in chats and classic projects in claude.ai before Claude stores them. As announced by Anthropic on December 4, 2026, file checks are in beta on Claude Enterprise, and they are off by default. If the hotel group is on Claude Enterprise and no Owner has turned the setting on, file checks are not running. They begin only after an Owner turns on Check files in Organization settings > Data and privacy > Inference hooks.